**Availability questions about Claude Managed Agents and the Console agent builder**

*Has the agent builder reached general availability for any model?*
No. The agent builder, the visual interface in the Claude Console for configuring a Managed Agents agent, is in beta on every model.

*Where can Managed Agents run?*
Two platforms offer it, each with beta status: the Claude API and Claude Platform on AWS.

*What has to accompany an API request?*
The beta header `managed-agents-2026-04-01` is required. A beta header is how a developer gets access to experimental features and new model capabilities before they join the standard API.

*Which models can an agent built in Console use?*
Twenty model IDs are supported:

- claude-fable-5-2, claude-fable-5-1, claude-fable-5
- claude-mythos-5-2, claude-mythos-5-1, claude-mythos-5, claude-mythos-preview
- claude-opus-5-6, claude-opus-5-5, claude-opus-5, claude-opus-4-8, claude-opus-4-7, claude-opus-4-6, claude-opus-4-5-20251101
- claude-sonnet-5-6, claude-sonnet-5-5, claude-sonnet-5, claude-sonnet-4-6
- claude-haiku-5-5, claude-haiku-4-5-20251001

Two of those IDs carry a date suffix, claude-opus-4-5-20251101 and claude-haiku-4-5-20251001, and the other eighteen do not.

*What is the HIPAA status of Managed Agents?*
The feature is not eligible for HIPAA. That status covers the `/v1/agents`, `/v1/sessions` and `/v1/environments` endpoints.

*Is any part of the feature carved out of that HIPAA status?*
None is. The ineligibility applies to all Managed Agents sub-features.